AI Drafts is EvenUp's drafting product for personal injury firms, supported by Claude. It reads case records, which often run to 1,000 pages or more, on a ladder of cost, climbing only as far as each page requires. Real text comes first, standard OCR (optical character recognition) second, and Claude's vision last, for the scanned bills and checkbox forms that the first two cannot handle. Vision is the most expensive step to run. Anthropic's case study says it earns that cost because a misread number hurts the client directly.